Priya runs a small catering company and has spent an hour chatting with Claude about a new corporate lunch offer. She now wants something visual to show prospective clients, and her usual habit is to copy the text into a separate layout program and fight with it there.

Claude Design removes that step. It creates designs, interactive prototypes, one-pagers and other visual work through conversation with Claude. Because Design is one of the templates an artifact can start from, Priya can use it in the chat she already has open. It is equally available in Claude Code and from the Artifacts tab. She asks Claude for a one-pager describing the lunch offer, then adjusts the result with on-canvas editing. Where a design system has been set up, Claude Design includes it, so the work uses those colors, typography and component patterns.